Adjusting Claude's model and effort settings follows a recommended order. Start at the default and see what comes back. If the result isn't right, first check that the prompt and files gave Claude what it needed. After that, change one setting at a time, beginning with effort, the signal of how hard the model should work. Changing a single setting per attempt makes it possible to tell what made the difference.